While reviewing test results for a geometry homework helper, a teaching assistant named Tomás finds an entry whose explanation of steps reads only "N/A". He is about to log the task as failed and discard it.

He should look at the other fields first. In the report produced by the Claude Cookbook "Tool evaluation" notebook (September 10, 2025; Python, Anthropic SDK), the Summary field holds the agent's account of its steps, and it can appear as "N/A" on a task that still passed. The notebook's sample report had such a case: for the surface area of a sphere with a volume of 500 cubic meters, the expected and actual answers were both `304.65`, the task was marked ✅, and the Feedback field still carried the agent's full critique of the calculator tool. Tomás takes the outcome from the Correct mark and reads Feedback for what to improve.